A policy gap counts as closed only once the policy owner has both applied and approved the redraft; writing the draft is not enough. For that reason Anthropic's regulatory-legal plugin tells Claude to leave the tracker entry open after drafting, to decline a request to close it immediately, and to offer a tracker update later, when the user reports that the change has been reviewed, applied and approved. The rule is a hard guardrail of the `/policy-redraft` skill in anthropics/claude-for-legal.